An HR coordinator, Tomasz, needs an onboarding guide for new hires. The material already exists in a benefits deck in his Google Drive, and he has been retyping slides into an empty file so he'll have something to hand to Claude.

He can skip the retyping with Claude Docs, the feature for writing shareable rich-text documents with Claude. When someone asks for a doc, Claude starts from the context it already has. It can draw on that person's files, memory, projects, skills, and the apps they've connected, so the work doesn't begin from a blank page.

With Google Drive connected, Tomasz can ask in any conversation: "Write an onboarding guide for new hires from the benefits deck in my Google Drive." Claude asks a few questions, then drafts the doc on screen. On Enterprise plans, Claude Docs turns on by default on October 15, 2026; on Free, Pro, Max, Ultra, and Team plans, it's on by default.